**We push HTTP hooks to our developers through managed settings. Can `httpHookAllowedEnvVars` go in the project's settings file to restrict those?**

To cover HTTP hooks your organization deploys, Claude Code needs `httpHookAllowedEnvVars` in managed settings. For other hooks, any settings file works: user, project, local, or managed.

This key lists the environment variables that covered hooks may insert into request headers, and a variable must also appear in the hook's own `allowedEnvVars`. Keep in mind that the arrays merge across settings files, so the effective list combines names from each file that sets it. If you build on the Agent SDK, pass a non-empty list through the `settings` option, because `managedSettings` ignores one.